`settings` is required on the Claude Tag Terraform resources `anthropic_beta_claude_tag_slack_channel` and `anthropic_beta_claude_tag_slack_workspace` (beta, Claude Enterprise organizations only). Terraform clears each of these five settings that you omit from it: `enabled`, `instructions`, `model`, `environment_id`, and `guest_policy`. The channel or workspace then inherits the setting, and the stored value can't be recovered. This clears all five:

```hcl
settings = {}
```

A direct Claude Tag API request behaves differently and leaves an omitted setting unchanged.